Giving Claude a tool in Ruby takes two classes: one describes the input and the other does the work. Below, a calculator's input has two floats and an enumerated operator, and `call(expr)` reads them as `expr.lhs`, `expr.rhs`, and `expr.operator`. The line `input_schema CalculatorInput` links the two. In the Anthropic Ruby SDK, the schema inherits from `Anthropic::BaseModel` and the tool from `Anthropic::BaseTool`.

```ruby
class CalculatorInput < Anthropic::BaseModel
  required :lhs, Float
  required :rhs, Float
  required :operator, Anthropic::InputSchema::EnumOf[:+, :-, :*, :/]
end

class Calculator < Anthropic::BaseTool
  input_schema CalculatorInput

  def call(expr)
    case expr.operator
    when :+ then expr.lhs + expr.rhs
    when :- then expr.lhs - expr.rhs
    when :* then expr.lhs * expr.rhs
    when :/ then expr.lhs / expr.rhs
    else raise ArgumentError, "Unsupported operator: #{expr.operator}"
    end
  end
end
```